**`param.NullStruct` in Go and `extraBodyParams` in PHP for clearing `multiagent`**

`param.NullStruct` is what the Go SDK uses to clear an agent's whole `multiagent` block, the settings for handing work to other agents, in a Claude Managed Agents (beta) update:

```go
Multiagent: param.NullStruct[anthropic.BetaManagedAgentsMultiagentParamsUnion]()
```

`extraBodyParams`, placed inside `requestOptions`, does the same job in the PHP SDK:

```php
requestOptions: ['extraBodyParams' => ['multiagent' => null]]
```

Both fragments go in the agent update call, and both express the API's `"multiagent": null`.